**Q: How many rows per bucket should I expect from `usage_report`?**

That depends on the data and on `group_by[]`. Each time bucket returned by the legacy Claude Enterprise endpoint `GET /v1/organizations/analytics/usage_report` has a `results` array with three possible shapes. It is empty when the bucket has no data. It holds a single combined row when you omit `group_by[]`. It holds one row per group when you pass dimensions such as `group_by[]=model`.

Grouped output is capped: a bucket reports at most its top 100 groups. A group beyond the cap has no row in that bucket, and there is no remainder row, so grouped buckets are not exhaustive when a dimension has more than 100 distinct values. Calls require an API key with the `read:analytics` scope.